`name` and `token_lifetime_seconds` both have fixed limits in Workload Identity Federation on Claude Platform. The `name` of an issuer, rule or service account must match `^[a-z0-9-]+$` and be 1 to 255 characters long, so `ci-deploy-2` is valid and `CI_Deploy` is not. `token_lifetime_seconds` must be an integer between `60` and `86400`, meaning 1 minute to 24 hours, and it defaults to `3600`. Anthropic rejects a lifetime outside that range at request time.